Volunteers keep a shared FAQ for a hobbyist forum, and one of them, who builds a birdsong-cataloguing app, is editing the entry on hosted agents that run code. Someone left a line reading, "HIPAA: probably depends on which part you use." She wants to replace the guess with a definite answer.

For Claude Managed Agents (beta), the answer does not vary by part. The HIPAA status is "Not eligible," and it applies to all Managed Agents sub-features. That includes cloud sandboxes, the isolated Linux containers that sessions get from a `type: cloud` environment. A project that needs HIPAA eligibility cannot obtain it from Managed Agents by picking a different sub-feature.

The zero data retention (ZDR) status is separate: it is also "Not eligible," but it has an exception for self-hosted Managed Agents under Legacy ZDR. The HIPAA status lists no such exception.